Before a stand-up, Hannah wants a quick summary of what her Claude Code session has done, and she has no time to wait for one to appear by itself. She types this at the prompt:

```
/recap
```

Claude Code generates a session summary on demand, capped at 400 characters.

Pleased with the result, she tells a teammate to send the same command from their Slack thread. A notice comes back and no summary does. That is expected: `/recap` runs only when you ask for it yourself. When the command arrives in a message relayed from a Slack, Teams, or project thread, the result is a notice instead of a recap. The same notice appears when `/recap` is part of a prompt sent by a cloud scheduled task, so Hannah can't get a daily recap that way either.